**My plan in C#: assign `ApiKey` from config when there's a value, otherwise assign null and let the Claude client fall back to my CLI login. Will that work?**

The fallback won't happen. In the Anthropic C# SDK, any assignment to `ApiKey` on `AnthropicClient`, null included, stops the client from reading an `ant auth login` profile. When you want the profile, construct the client with `AnthropicClient client = new();` and leave the property untouched.

Set `ApiKey` only when a specific key must be injected, and never hardcode its value. This form reads it from a variable and throws if the variable is missing, so null is never assigned:

```csharp
using Anthropic;

AnthropicClient client = new() {
    ApiKey = Environment.GetEnvironmentVariable("MY_API_KEY") ?? throw new Exception("MY_API_KEY is not set")
};
```